When a caller builds a request with the Anthropic SDK for Python, SDK code should not validate it, reorder it, fill in defaults or drop any part of it, and it should not repeat on the client a validation that the API already performs. Code should also not fail when it meets an enum member, a union variant or a field unknown to that version. Reviewers report each of these as Important, following REVIEW.md in the anthropics/anthropic-sdk-python repository.